The text editor tool comes in three versions in the `tools` array of the Claude Messages API, and each `type` is paired with a fixed `name`. Version `text_editor_20250124` is named `str_replace_editor`. Versions `text_editor_20250429` and `text_editor_20250728` are both named `str_replace_based_edit_tool`. That name is what the model uses to call the tool, and it is the value that appears in `tool_use` blocks.

```json
{"type": "text_editor_20250124", "name": "str_replace_editor"}
```

```json
{"type": "text_editor_20250429", "name": "str_replace_based_edit_tool"}
```

```json
{"type": "text_editor_20250728", "name": "str_replace_based_edit_tool"}
```